A legal team's agreements with one vendor may be recorded in a contract lifecycle management (CLM) system, a customer relationship management (CRM) system, email, document storage and chat. Pulling their status from all connected systems into one view of the legal relationship, with gaps and upcoming deadlines identified, is the job of vendor-check. That skill ships in the Legal Productivity Plugin, which Anthropic keeps in the anthropics/knowledge-work-plugins repository on GitHub.